Being on Claude Free, Pro, or Enterprise rules a person out of receiving monthly Claude API credits with their subscription. A plan that isn't active, or isn't in good standing, is ruled out as well, even when it is one of the qualifying types. New subscribers also face a waiting period, with claiming opening up after 7 days on an eligible plan. What remains once those conditions are met is the group entitled to subscriber API credits: holders of Claude Max, Ultra, and Team plans.